**`run_tool(name, tool_input)`: a dispatcher for Claude tool calls**

`run_tool` is a function you write yourself in Python to route Claude API tool calls. It receives the name and input from a `tool_use` block, branches on the name, and returns that tool's output as a dict. For a name it does not recognize, it returns `{"error": f"Unknown tool: {name}"}`. An agentic loop, which runs tools until `claude-opus-5-6` stops requesting them, calls it as `run_tool(block.name, block.input)`. The results below are hardcoded stand-ins for a real calendar API.

```python
def run_tool(name, tool_input):
    if name == "create_calendar_event":
        return {
            "event_id": "evt_123",
            "status": "created",
            "title": tool_input["title"],
        }
    if name == "list_calendar_events":
        return {
            "events": [{"title": "Existing meeting", "start": "14:00", "end": "15:00"}]
        }
    return {"error": f"Unknown tool: {name}"}
```